**Q: Need to save whole Claude responses to disk as test fixtures. Do I have to copy every field into a dictionary by hand? Python SDK.**

A: No, two helper methods cover it. In the Anthropic Python SDK, the `Message` that `client.messages.create(...)` returns is a Pydantic model, meaning a typed Python object with declared fields. Call `message.to_json()` to serialize that model to JSON, or call `message.to_dict()` to get a plain dict.

```python
import anthropic

client = anthropic.Anthropic()
message = client.messages.create(
    model="claude-opus-5-6",
    max_tokens=1024,
    messages=[{"role": "user", "content": "Hello"}],
)
print(message.to_json())  # JSON serialization
print(message.to_dict())  # plain dict
```

For fixture files, `to_json()` is the natural fit. Choose `to_dict()` when the next step is Python code that works with ordinary dictionaries, such as an assertion on a key.